Organization instructions on Claude Team and Enterprise plans can serve many purposes. Examples include team identity (what "our product" refers to), communication standards (formal English, active voice), and response formatting ("Prefer concise responses under 300 words"). Others supply domain context ("claims" means insurance claims, not legal claims), referral guidance (sending HR policy questions to an HR contact instead of giving policy advice), and data handling reminders (leaving customer names, account numbers, and other personally identifiable information out of responses and generated artifacts).